**Reusing my everyday browser profile would save setup time, since all my sessions are already signed in. Fine for Claude's browser use tool?**

No. Start the browser with a fresh profile that holds no credentials. A webpage can carry a prompt injection, meaning text written to redirect Claude, and you limit what it can reach by isolating Claude from sensitive data and actions. Your daily profile would put every signed-in account within that reach.

Some tasks can't avoid a logged-in session. For those, create a dedicated low-privilege account for the agent instead of sharing your own, and keep a human confirmation step on any action that changes the account.